**Q: We use a lot of Brightcove beyond basic hosting: rights rules, Cloud Playout, ad setups, Gallery. How much of that can I reach from Claude?**

A: All of the areas you named are covered by the Brightcove MCP server, the connection between Claude and a Brightcove account. For access and delivery, it lets you manage playback authorization, playback rights and delivery rules. It also manages Cloud Playout channels and SSAI (server-side ad insertion) ad configurations. In addition, the Brightcove listing in the Claude marketplace says you can work with Gallery, Interactivity, Audience and Social. What you can do in each area depends on your Brightcove account, since every action runs under that account's permissions.